**Briefing: limits to plan around in the Redshift Data API**

The figures below come from the Amazon Redshift Data API reference in the redshift plugin of Anthropic's claude-tag-plugins repository.

**Concurrency.** Each cluster or workgroup may have 500 active statements, meaning those in `SUBMITTED` or `STARTED` status. It may also have 500 sessions, the reusable connections identified by a `SessionId`; one more produces `ActiveSessionsExceededException`. Within a session, queries run one after another.

**Size.** A query string is limited to 100 KB and a single result row to 64 KB. A full result may reach 500 MB after gzip compression, and anything larger calls for a `LIMIT` clause or an `UNLOAD` to S3. `BatchExecuteStatement` accepts 40 statements.

**Time.** Statements may run for 24 hours, and results stay available for 24 hours. A `ClientToken`, the idempotency key, is honored for 8 hours. A session expires after `SessionKeepAliveSeconds` of inactivity (24 hours at most) and has a hard 24-hour lifetime that kills any query still running. It has no close action.

**Request rate.** These limits are in TPS and are not adjustable.

| Action | TPS |
|---|---|
| `DescribeStatement` | 100 |
| `ExecuteStatement` | 30 |
| `GetStatementResult` | 20 |
| `BatchExecuteStatement` | 20 |
| All other actions | 3 |

The last row governs schema discovery. `ListDatabases`, `ListSchemas`, `ListTables` and `DescribeTable` all fall under 3 TPS, and all four page through `MaxResults` and `NextToken`. `DescribeTable` takes a `Schema` and a `Table` and returns `TableName` with a `ColumnList`, which can take more than one page for a table with many columns.